An operations director, Yusuf, is preparing staff for December. He forbade Claude from deleting meetings, left the other mail and calendar actions untouched, and assumes his permissive overall setting means they will all run freely.

His Enterprise organization added Claude's Microsoft 365 connector before November 9, 2026, so 11 Outlook, Calendar, and Teams write tools carry a limit that makes users confirm each use by default; Team plans work the same way. When Anthropic removes the limit on or after December 9, 2026, any of the 11 not set individually will be set to Needs approval, even if the connector's default restriction is No restriction, unless the whole connector is Blocked. Saved settings are kept, so Yusuf's delete-event tool stays Blocked while the untouched tools become Needs approval. Organizations that have enabled HIPAA aren't part of this change.